Two teams adopt Claude Fable 5.2 for computer use, and both currently declare `computer_20251124`. The first team calls the model through Amazon Bedrock, where that tool triggers no 400 error, so this breaking change doesn't force an edit. The second uses Claude Platform on AWS, which is not covered by the Amazon Bedrock exception. Like anyone running outside Amazon Bedrock, the second team must move to the computer use toolset, `computer_toolset_20260801`.